**Q: Do I have to list Anthropic's official marketplace in `extraKnownMarketplaces` before I can require one of its plugins in Claude Code?**

Not if you enable one of its plugins. Anthropic's official marketplace, `claude-plugins-official`, needs no `extraKnownMarketplaces` entry when `enabledPlugins` sets one of its plugins to `true`. An entry of the form `name@claude-plugins-official`, with the plugin's name before the `@`, declares the marketplace by itself wherever these keys apply.

The exception comes when you enable none of its plugins. If you still want `claude-plugins-official` registered on every machine in that case, give it an explicit entry under `extraKnownMarketplaces` in your managed settings, the organization-wide policy that Claude Code reads.